**Troubleshooting: the dashboard says every turn ran on Claude Fable 5**

**Symptom.** A service calls Claude Fable 5 with fallback to Opus 4.8 enabled. Its usage dashboard attributes all turns to `claude-fable-5`, although some responses report Opus 4.8.

**Cause.** The dashboard logs the model that was requested. Fallback retries a turn that Fable 5's safety classifiers refused on another model, and the calling code may see no sign of it. With the Anthropic Python SDK's beta refusal-fallback middleware, for example, a non-streaming call is wrapped in a `BetaFallbackState` and the retry on Opus 4.8 happens transparently:

```python
from anthropic import Anthropic, BetaFallbackState, BetaRefusalFallbackMiddleware

client = Anthropic(
    middleware=[BetaRefusalFallbackMiddleware([{"model": "claude-opus-4-8"}])],
)
state = BetaFallbackState()

with state:
    message = client.beta.messages.create(
        model="claude-fable-5",
        max_tokens=1024,
        messages=[{"role": "user", "content": "Hello, Claude"}],
    )
print(f"served by: {message.model}")
```

The `model` argument here is always `claude-fable-5`, whichever model ends up answering. Any metric recorded against that argument is wrong whenever a fallback takes place.

**How to confirm.** Compare the request with the response. A Claude API response's `model` field holds the model that actually answered, so a turn served by the fallback reports Opus 4.8. In the code above, that value is `message.model`. A difference between the requested model and the printed one shows that the turn was not served by Fable 5.

**Fix.** Stop deriving the serving model from the request. Build the analytics from `usage.iterations` in the final usage record of each turn, because that is the dependable per-turn check for Fable 5 traffic with fallback.